Seating charts keep hitting errors in a wedding-planning app on `claude-sonnet-5-6`: "add this guest" and "put this guest at table 4" land in the same reply, though the second needs the first. The developer still wants the florist and caterer lookups requested together.

Multiple tool calls in one response is parallel tool use, on by default in the Messages API. Disabling it would limit every response to a single call, including the unrelated lookups. One line in the system prompt addresses the narrower problem:

```text
Only batch tool calls that are independent of each other.
```

The line reduces how often dependent calls share a batch, so the app still handles the cases that remain. It can run the batch in order and return `is_error: true` for calls skipped after a failure. It can also run concurrently and return `is_error: true` with the natural error message, after which Claude reissues the call.